**Telling whether an eval suite is working**

How many regressions does CI catch, compared with those discovered in production? That comparison, derived from the incident tracker, is the lagging indicator for a Claude Code eval suite (prompts graded by checks). Earlier signals come from two other numbers. One is the time between a production incident and its permanent eval. The other is the trend in pass rate, reported by the suite with each run. Claude Academy's AI-native SDLC playbook labels these two the leading indicators of continuous evals.